A freelance developer named Tomás has set up the hookify plugin from Anthropic's claude-plugins-official repository and wants to write a rule by hand. He does not know what kind of file to create or where to save it.

According to the plugin's writing-hookify-rules skill, each rule is a markdown file. It opens with YAML frontmatter, a block of settings between two `---` lines, which defines the pattern to watch for. The markdown after it is the message shown when the pattern matches. Rules are stored under the `.claude` directory using the name format `.claude/hookify.{rule-name}.local.md`.

For a rule about risky deletes, Tomás could save:

```
.claude/hookify.dangerous-rm.local.md
```

The skill lists `hookify.md` as a bad name because it is missing `.local`, and `danger.local.md` because it lacks the hookify prefix.